**Which models can I use adaptive thinking with?**

*Is it a preview for only the newest Opus?*

No. Adaptive thinking, where Claude determines per request whether and how long to think, is a stable feature of Claude Platform, and it covers several model families. The supported model IDs are:

- **Fable:** `claude-fable-5-2`, `claude-fable-5-1`, `claude-fable-5`
- **Mythos:** `claude-mythos-5-2`, `claude-mythos-5-1`, `claude-mythos-5`, `claude-mythos-preview`
- **Opus:** `claude-opus-5-6`, `claude-opus-5-5`, `claude-opus-5`, `claude-opus-4-8`, `claude-opus-4-7`, `claude-opus-4-6`
- **Sonnet:** `claude-sonnet-5-6`, `claude-sonnet-5-5`, `claude-sonnet-5`, `claude-sonnet-4-6`
- **Haiku:** `claude-haiku-5-5`

The list includes `claude-opus-4-6` and `claude-sonnet-4-6`, so an app on either of those models can use adaptive thinking without switching models.